A junior engineer at a property-management firm built a screen that shows the email alerts for a Zoom message box. It lists them fine, but when he reuses the same URL to save a change, the path does not match anything in the endpoint list.

The cause is one letter. In the Zoom Contact Center API, as the Zoom plugin in Anthropic's knowledge-work-plugins repository inventories it, listing inbox email notifications uses a plural path and updating uses a singular one:

```
GET   /contact_center/inboxes/{inboxId}/email_notifications   Getinboxemailnotificationlist
PATCH /contact_center/inboxes/{inboxId}/email_notification    Updateaninboxemailnotification
```

He keeps `email_notifications` for the GET and switches his save request to PATCH on `email_notification`, both under `https://api.zoom.us/v2`.